A Retrieval Augmented Generation (RAG) pipeline for Claude runs in four steps:

1. Split the document into smaller chunks, such as Strategy Outlook, Risk Factors and Balance Sheet for a financial report.
2. When a user asks a question, analyze what they are looking for.
3. Find the chunks most relevant to that question.
4. Include only those relevant chunks in the prompt to Claude.

The first step is preprocessing, while the remaining three happen in response to a user's question.